**Briefing: what the clinical-note-extract assertion output looks like**

*What is recorded?* For each finding in a clinical note, the clinical-note-extract skill from the healthcare plugin in Anthropic's anthropics/healthcare repository captures its relationship to the patient on three independent axes, not one label. They are `presence` (`present`, `absent`, `possible`), `temporality` (`current`, `historical`, `hypothetical`) and `experiencer` (`patient`, `family_member`, `other`). The first value in each list is the default.

*Why might an axis be missing from a record?* The skill's assertion-classes reference says to set an axis only when the note moves it off its default and to omit it otherwise.

*How is family history handled?* A relative's finding moves `experiencer`, while the other two axes follow the wording. The skill's example table gives three cases:

| note text | presence | temporality | experiencer |
|---|---|---|---|
| "Mother with breast cancer." | present | current | family_member |
| "No family history of early CAD." | absent | current | family_member |
| "Father may have had Huntington's." | possible | historical | family_member |

One axis moves in the first sentence, two in the second and all three in the third.

*Do other systems use this shape?* According to the skill's reference, cTAKES, MedSpaCy, Amazon Comprehend Medical and Google Healthcare NLP use it as their output shape.

*Does it correspond to a terminology standard?* The reference says that the model maps directly to the situation-with-explicit-context attributes of SNOMED CT, namely finding context (408729009), temporal context (408731000) and subject relationship context (408732007).